**Returning a session title or context on prompt submission (Python Agent SDK)**

A hook callback that runs when a prompt is submitted can return a string under `sessionTitle`, a string under `additionalContext`, and a boolean under `suppressOriginalPrompt`, in any combination, since none of them is required. In the Claude Agent SDK for Python, these keys go inside `hookSpecificOutput` with `hookEventName` set to `"UserPromptSubmit"`. The type defining them is `UserPromptSubmitHookSpecificOutput`.

```python
async def on_prompt(input_data, tool_use_id, context):
    return {
        "hookSpecificOutput": {
            "hookEventName": "UserPromptSubmit",
            "sessionTitle": input_data["prompt"][:40],
        }
    }
```